**Q: What fields does an `sshConfigs` entry need? And what if my server uses another port or a specific key file?**

`sshConfigs`, which adds SSH connections to the environment selector of the Claude desktop app, is an array of objects and is unset by default. Every object needs three fields: `id`, `name`, and `sshHost`. Two more are optional and cover your cases, `sshPort` and `sshIdentityFile`.

This minimal entry creates a connection named `Dev VM` that connects to `dev.example.com`:

```json
{
  "sshConfigs": [
    {
      "id": "dev-vm",
      "name": "Dev VM",
      "sshHost": "dev.example.com"
    }
  ]
}
```

The key belongs in user settings or managed settings.